Users in China should be served the Zoom Meeting SDK for Web from a China-specific CDN at `jssdk.zoomus.cn`, according to the web reference of the Zoom plugin in Anthropic's knowledge-work-plugins repository. The switch has to happen ahead of the WebAssembly preload, so it is written above `ZoomMtg.preLoadWasm()`. The function that makes the switch is `ZoomMtg.setZoomJSLib`, given the CDN's library URL and the path `'/av'`.

```javascript
ZoomMtg.setZoomJSLib('https://jssdk.zoomus.cn/{VERSION}/lib', '/av');
ZoomMtg.preLoadWasm();
```